**Our authorization server only works with pre-registered clients. I assumed Claude custom connectors demand dynamic registration, so are we locked out?**

You aren't locked out. Dynamic Client Registration (DCR) and Client ID Metadata Documents (CIMD) are two of Claude's options, and a third exists for setups like yours. A customer registers an OAuth client with you, then enters its client ID in the dialog Claude shows when they add your remote MCP server as a custom connector. Claude then identifies itself to your authorization server with that ID. The tradeoff is that customers have to register a client with you before connecting, which is the step that CIMD or DCR support would spare them.